**My personal Claude account is Free, but my company has a Team plan and I'm a member. Do I really have to pay for an upgrade to get Claude for Outlook working?**

No upgrade is needed. Claude for Outlook is unavailable on the Free plan, but membership in an organization on a Team or Enterprise plan covers you, provided you choose that organization when you sign in.

On the sign-in page that opened in your browser, do this:

1. Select "Try a different account".
2. Choose your company's organization.
3. Select "Connect" again.

If the sign-in code in the Claude pane expired in the meantime, select "Start over" in the pane to begin signing in again.